**Making transcripts larger in Claude Desktop**

Zoom is the way to enlarge a transcript in Claude Desktop. Transcripts have a single text size, so there is no separate size control to look for. Anyone who remembers one is thinking of the Transcript text size setting, which Claude Desktop v6.6395.0 took out on 2026-11-17.